**Q: I own a Claude-powered app and reviewed five pilot cases from its new eval. I agree with the grader on four. That's 80%, so good enough to approve?**

Not yet. If you would have scored even one pilot case differently, the rubric isn't ready. Revise it, then review a fresh batch of graded cases, and repeat until your judgment and the grader's line up. Only then give an explicit yes on the final version. As you read each case, ask two more questions: is there something you care about that the grader isn't measuring, and is it penalizing something that you don't actually mind?